The Transactional Email & Deliverability - Automations.app plugin drafts several kinds of transactional email, according to its listing in the Claude marketplace on claude.com. The listing names receipts, order and shipping updates, password resets, magic links, verification codes, and booking reminders as the messages that the plugin can draft for ecommerce, SaaS, and service websites.